A team lead is adding developers in two new countries, and each newcomer loses hours troubleshooting a local setup while senior colleagues drop their own work to help.

Cloud Accounting Plus, one of Money Forward's fastest-growing products, faced this when its development team expanded from Tokyo and Kansai to include teams in India and Vietnam. Anthropic's case study says onboarding previously meant hours of troubleshooting and senior engineers being pulled away.

Money Forward built an automated onboarding system on Claude Code. A new member runs one simple command:

```
/onboarding
```

The command guides the new member through the process interactively. The system handles frontend, backend and end-to-end repository setup. This command belongs to Money Forward's own onboarding system, which the company built for its engineers.